**Finding out what blocks an organization from using Claude in Claude for Government**

When organizations in a Claude for Government tenant are not yet able to use Claude, the tenant administrator needs two things: the cause and the place to fix it. One page of the tenant admin portal supplies both, showing each blocker alongside where it is resolved. That page is called Readiness.